**Plugins that scan-plugins does not review**

The scan-plugins GitHub Action (anthropics/claude-plugins-community) declines the AI review for a plugin that has any of the following:

- a file that isn't text, other than zip archives of at most 4 KB, images, fonts and documents
- a submodule
- a Git LFS file or other git filter
- a symlink that doesn't lead straight to one of the plugin's own files
- names that differ only in case
- one file with too much text for a part (large plugins are sent in parts of at most 1 MB)
- more than 40 parts
- over 5,000 files